For a podcast archive's search-and-summary service, a developer needs to know how many transcripts she can send in one request and how long a season digest can be. Her current workaround is a splitter tuned to guessed limits.

Claude Fable 5.2 and Claude Mythos 5.2 share the numbers that she needs. Each has a context window of 1M tokens, which is both the default and the maximum, so there is no larger size to opt into. Each can produce up to 128k output tokens, which caps the length of a digest.

Both models use the tokenizer introduced with Claude Opus 4.7. The tokenizer decides how text is divided into tokens, so her splitter should measure transcripts by that tokenizer's counts and check them against the 1M token window before deciding whether to split.